User and workspace IDs turn up in three places in the example 200 response of Update API Key, the beta Claude API call `POST /v1/organizations/api_keys/{api_key_id}`. The ID `user_01WxYzAbCdEfGhJkMnPqRsTu` appears as `id` beside `"type": "user"` in `created_by`, and again as `user_id` beside `"type": "user_actor"` in `principal`. The ID `wrkspc_01AbCdEfGhJkLmNpQrStUvWx` appears as `workspace_id` beside `"type": "workspace"` in `scope`. The same example gives `"user"` as the value of `key_type`.